**How do I skip the intro sentence without prefilling?**

*I just want the answer itself from Claude Sonnet 5.6, with no lead-in. Prefill is out, since that model returns a 400.*

Ask for a direct answer in the system prompt. In the Claude Messages API, that's the `system` field, and `messages` should end with a `user` message. A Python example:

```python
import anthropic

message = anthropic.Anthropic().messages.create(
    model="claude-sonnet-5-6",
    max_tokens=1024,
    system="Answer directly, with no preamble.",
    messages=[{"role": "user", "content": "Can you describe LLMs to me?"}],
)
```

A prefill (an `assistant` message placed last, accepted only by Claude 4.5 and earlier models) fixed the first words. The system prompt only requests the behavior, so verify the response's text if your code depends on how it begins.